**Accounting for every install's certificate authority**

To match the **Certificates** list of a Claude Enterprise MCP tunnel against your deployments after revoking a setup token, you need coverage of all installs. Stopped ones count, and so do installs sharing a host or cluster with another. Target each one separately: by deployment directory for Docker Compose, by install name and cluster context for Helm. Hosts that were added beside a first host use that first host's CA, and a forward proxy's CA shouldn't be expected in the list. The value collected from each install is its CA fingerprint.